**Q: Am I right that breakout rooms and AI Companion in the Zoom Meeting SDK both go a layer deeper than the controller itself?**

Yes. The Zoom plugin's singleton hierarchy guide (anthropics/knowledge-work-plugins) marks both of these cross-platform controllers as having Level 3 helpers. In that hierarchy, Level 2 controllers come from the meeting service and Level 3 helpers, for specialized sub-features, come from a controller.

`IMeetingBOController`, obtained with `GetMeetingBOController()`, handles breakout rooms; its helpers are `IBOCreator`, `IBOAdmin`, `IBOAssistant`, `IBOAttendee` and `IBOData`. `IMeetingAICompanionController`, obtained with `GetMeetingAICompanionController()`, handles AI Companion features; its helpers are `IMeetingAICompanionSmartSummaryHelper`, `IMeetingAICompanionQueryHelper` and the deprecated `IMeetingSmartSummaryHelper`.

```cpp
IMeetingBOController* boCtrl = meetingService->GetMeetingBOController();
IBOCreator* creator = boCtrl->GetBOCreatorHelper();
```